**In Python I pass `system` to Claude as a plain string. Where would the cache marker even go if I want to pre-warm it?**

Switch `system` to a list of blocks and put `cache_control` on the text block. With the Anthropic Python SDK, a pre-warm call sent before users arrive looks like this:

```python
client = anthropic.Anthropic()

prewarm = client.messages.create(
    model="claude-opus-5-6",
    max_tokens=0,
    system=[
        {
            "type": "text",
            "text": "You are an expert software engineer...",
            "cache_control": {"type": "ephemeral"},
        }
    ],
    messages=[{"role": "user", "content": "warmup"}],
)
print(prewarm.stop_reason)  # "max_tokens"
print(prewarm.content)  # []
print(prewarm.usage)
```

Setting `max_tokens=0` makes the API write the prompt cache and return without a reply. The three printed attributes show the result, and `prewarm.usage` includes `cache_creation_input_tokens`, which confirms the write. Replace the shortened text with your full system prompt, because a prefix must meet the minimum cacheable length for your model and platform.